**Same value before and after, yet a change was counted**

You read an organization's plugin marketplace, see `not_available` as its default installation setting, write `not_available` back, and the Plugins API for Claude Enterprise counts a change. The explanation is that nobody had set a default before: the displayed value was a stand-in for an absent setting, and your request stored the first real one. Sending the identical request a second time does nothing, since rewriting a stored `default_installation_preference` with the same value is a no-op.